**I'm new to the Compliance API and keep getting a plain `Not found`. What should I check first?**

Start with the credential, since a missing or wrong key produces this 404 `not_found_error`. Confirm that the key travels in the `x-api-key` header, then look at its prefix. It has to begin with `sk-ant-api01-` (a Compliance Access Key) or `sk-ant-admin01-` (a Console Admin API key).

Next, compare endpoints. A path that doesn't exist returns the identical response, so if the header and key are correct and only one path fails while your other calls succeed, check that path against the Compliance API reference.

These steps cover key-based requests. Flagged message reads, Claude Platform on AWS and Claude Models on Google Cloud (Anthropic managed) use other credentials, and the Security posture endpoint has its own causes for a bare `Not found`.